A developer-tools company has two lines of business. It sells a finished code-review app, and it also sells API access that other companies call from their own software. One of the API buyers hears that app customers can apply to Anthropic for zero data retention (ZDR) and asks for the same link.

The vendor shouldn't send it. On Claude Platform, a company that buys API access from a vendor corresponds to a `passthrough` user profile, and it can't get ZDR through the path where end customers (a vendor's customers) apply to Anthropic from an enrollment link. That path uses user profiles with `access_type` set to `application`. It's meant for an established, verifiable company that has a direct agreement with the vendor and uses the vendor's product for its own internal business use.